**Must I replace `fetch` just to change a few of its settings?**

*All I want is to tweak the options the Claude client passes to fetch. Writing a whole wrapper function seems like a lot. And what if one request needs different settings?*

No wrapper is required. The Anthropic TypeScript SDK (`@anthropic-ai/sdk`) accepts a `fetchOptions` object holding `RequestInit` options, the settings type for `fetch`. It leaves the `fetch` function itself in place:

```typescript
const client = new Anthropic({
  fetchOptions: {
    // `RequestInit` options
  }
});
```

You can provide `fetchOptions` when creating the client or when making a request, and request-specific options override the client's.

Proxies are configured through the same object, with options specific to each runtime: `dispatcher` on Node.js, `proxy` on Bun, and `client` on Deno.